**Two implementations compared: a round trip between Claude Fable 5.1 and Claude Opus 5.5**

Two teams build the same feature on the Claude API: a conversation begins on Claude Fable 5.1, takes one turn on Claude Opus 5.5, and returns. Both models have preserved thinking, which governs whether a thinking block from an earlier turn is usable when it is sent back. Opus 5.5 can't read blocks written by Fable 5.1.

**Team A deletes the blocks.** Expecting an error from unreadable reasoning, this team strips Fable 5.1's thinking from its stored history before calling Opus 5.5. The precaution is unnecessary, and it does lasting damage. Removal by your own code is the only way a switch loses reasoning for good, so Fable 5.1 has none of its old blocks when the conversation returns.

**Team B changes the model ID and nothing else.** It holds a single history for both models, thinking included. On the Opus 5.5 request, the API drops the Fable 5.1 blocks for that request alone, and Opus 5.5 answers without them. Those blocks aren't billed. On the return, Fable 5.1 reads its own blocks and also the block that Opus 5.5 wrote, and these usable blocks stay in context and are billed as input. Everything remains valid because the API never modifies your messages and a drop doesn't count as a change to the conversation.

**Where the error risk lies.** A block that the new model can't use never produces an error. A 400 error can come from the prefix check, which a block fails when the `system` prompt, `tools` or an earlier message ahead of it has changed. Team B leaves all three untouched.